The owner of a small wine import business wants her agent to start each run already knowing her suppliers and to carry notes from one run to the next.

Claude Managed Agents offers a memory store for this. She creates one with `POST /v1/memory_stores`, sending a `name` and a `description`. The agent is shown the description, so it should say what the store holds. She seeds the store with `POST /v1/memory_stores/$MEMSTORE_ID/memories` and a body such as `{"path":"/context.md","content":"..."}`.

The store is attached through the `resources` array of a session or deployment. On a session this can only be done at creation time:

```json
"resources":[{"type":"memory_store","memory_store_id":"memstore_...","access":"read_write","instructions":"..."}]
```

The agent then finds the store mounted under `/mnt/memory/<store-name-slug>/`. The exact path appears as `mount_path` on the resource.